Wedding photographer Daniel finds an add-on for Claude that looks useful for his bookings. It was made by a developer he has never heard of, and he figures that anything in the catalog has been fully vetted.

The listing carries the Community label, which in Claude's Connectors Directory means a third-party developer built the connector. Anthropic screens Community connectors before they are listed, but it hasn't reviewed them in depth. Anthropic also doesn't control which tools a Community developer makes available, and it can't guarantee that they will work as intended or that they won't change. The decision therefore rests on trust in the developer. Daniel should connect only if he trusts whoever built it, and skip the connector if he can't establish that trust.